**Q: Can two Claude SDK clients with different fallback lists share one state object? One lists three models and the other lists one.**

Give each client its own. In client-side fallback, the beta SDK middleware that retries refused requests on the models that you list, the state object records which model answered. If that state has been shared with a middleware whose list is longer, the SDK can report that the state's index is out of bounds. Your setup fits that pattern: a state used with the three-model list and then handed to the one-model client.

The fix for the error is a separate state for each client. Within a single conversation on one client, keep passing the same state object with each request.